When shared request-building code adds the same options to every Claude Messages API call, the calls that skip reasoning can end in a 400 error although the model accepts the off value. Check what came along from the preserved thinking setup. One of its fields conflicts with turning off thinking, so a request that includes it with thinking off is refused. That field is `block_binding`.